**Fields of `web_fetch_result`**

A `web_fetch_result` object (schema name `BetaWebFetchBlockParam`) is the success content of a `web_fetch_tool_result` block in the beta Messages API of the Claude API. It holds three data fields. `content` is a document block of the schema type `BetaRequestDocumentBlock`. `url` is a string giving the fetched content URL. `retrieved_at` is optional and may be null; when set, it is an ISO 8601 timestamp of when the content was retrieved.